Auto, the model router for Claude Enterprise, launched on December 14, 2026 with separate roles for its two smaller models. It assigned Claude Haiku 5.5 to short, simple tasks, such as summarizing an email thread, extracting data, or fixing grammar. It assigned Claude Sonnet 5.5 to everyday work, such as drafting documents, updating records across connected apps, and completing finance and accounting tasks. Anthropic noted that this matching may change over time, including as new models become available.